A property-management platform starts an agent run for every building's monthly owner report. All of the reports are judged by the same criteria, and the developer has been pasting that long block of markdown into each request.

In Claude Managed Agents (beta), those criteria are the rubric of an outcome, the document that a grader checks the agent's artifact against. A rubric meant for reuse across sessions can be uploaded through the Files API and then referenced by ID.

In the Python SDK, for an existing `session`:

```python
from pathlib import Path
from anthropic import Anthropic

client = Anthropic()

rubric = client.files.upload(file=Path("/tmp/rubric.md"))

client.beta.sessions.events.send(
    session_id=session.id,
    events=[
        {
            "type": "user.define_outcome",
            "description": "Build the monthly owner report in .xlsx",
            "rubric": {"type": "file", "file_id": rubric.id},
        }
    ],
)
```

Each later session passes the same `rubric.id` as the `file_id` of a rubric whose `type` is `file`.